Someone who wants to reach QuickDesign without installing a program can use claude.ai in the browser, Claude Desktop's connector UI or another MCP-aware client, all of which talk to the Remote HTTP MCP server hosted at `https://app.quickdesign.io/api/mcp`. Someone working in a terminal, a script, Claude Code or Claude Desktop can instead run the locally installed `quickdesign` binary. These two routes lead to one backend, and the quickdesign skill calls them the MCP path and the CLI path.